**Local MCP servers on the runner image**

A local MCP server installed on the runner image is the in-network alternative to a claude.ai connector in a Claude Code self-hosted environment. Runners are the processes you deploy in your own network to execute cloud sessions. Because Anthropic calls claude.ai connectors from its own infrastructure, their traffic leaves your network. Running the equivalent tools as local MCP servers on the image is the approach to use when tool traffic must stay inside. Self-hosted environments are a public beta for Team and Enterprise plans.